WIF (Workload Identity Federation) setup for GitHub Actions, which gives workflows short-lived access tokens for the Claude API, has these prerequisites:

- A GitHub repository in which you are able to edit workflow files and grant the `id-token: write` permission.
- Claude Console permission, for your Anthropic organization, to create service accounts, federation issuers and federation rules.
- Your Anthropic organization ID, shown on the Organization page at `platform.claude.com/settings/organization`.
- Familiarity with the three WIF concepts: service accounts, federation issuers and federation rules.